**Platform Zero Data Retention terms for cloud provider customers**

For an organization that uses Claude through a cloud provider, the Platform Zero Data Retention terms matter only for promptable offerings. Before running such an offering on Claude Opus 5.6 with zero data retention, the organization accepts these terms, unless terms it has already signed cover the model. Internal use and non-promptable offerings call for no additional terms with Anthropic, provided that the organization's Anthropic account team has confirmed its eligibility.